Claude responds best when treated like a capable assistant who needs clear direction, according to the key takeaway on clear and direct prompting in Anthropic's "Building with the Claude API" course. It should not be treated as someone who has to guess what the writer wants. In practice, the prompt starts with a direct action verb, such as "Write" or "Generate," and is specific about the task.